If clicking around a Claude Design prototype does nothing, look above the artboard, the frame that holds the screen, and press Play. A missing Play button calls for a different step: tell Claude to make it clickable. You can also request this from the start by adding "Make it clickable" to the prompt that describes the screen.